Whether a computer use request needs a beta header depends on the tool version it declares. The earlier `computer_20251124` version requires one, and it is the only route for Claude Opus 4.7, Claude Opus 4.6, Claude Sonnet 4.6 and Claude Opus 4.5. On a model such as `claude-opus-5-6`, a Messages API request goes out with no beta header: it holds a user prompt calling for desktop interaction, any optional extra tools, and this one `tools` entry for the computer use toolset:

```json
{"type": "computer_toolset_20260801"}
```